`parsed_output` is an attribute of the response returned by `client.messages.parse()` in the Python SDK for the Claude API. When the call passes a Pydantic model in `output_format`, this attribute exposes the parsed result of structured outputs, the feature that makes Claude's response follow a JSON schema.

```python
from pydantic import BaseModel

client = Anthropic()


class Classification(BaseModel):
    category: str
    confidence: float
    tags: list[str]
    sentiment: str


feedback_text = "Checkout kept timing out on my phone."
response = client.messages.parse(
    model="claude-opus-5-6",
    max_tokens=1024,
    output_format=Classification,
    messages=[{"role": "user", "content": f"Classify this feedback: {feedback_text}"}],
)

print(response.parsed_output)
```

The final line prints the classification that `claude-opus-5-6` returned.